**Sequential narration of a slide deck**

Sequential narration is the Claude Cookbook's recommended way to convert a slide deck to text: Claude narrates the deck from start to finish. The recipe describes the method as passing Claude the current slide and its prior narration. Its sample code for the Claude API, which uses the Python SDK and `claude-sonnet-5-5`, works differently from that description. It sends the entire PDF along with one narration prompt, and that prompt ends by asking for everything at once:

```text
Show the full response in a single message.
```